**Under zero data retention, what actually stays behind after a structured outputs call to Claude: the prompt, the answer, the schema?**

Only the JSON schema. It is cached temporarily for optimization, for up to 24 hours since it was last used.

Prompts and responses are processed with zero data retention (ZDR) and aren't kept beyond the API response, with exceptions: when a model's own data retention requirements apply, or where retention is needed to comply with law or combat misuse.

The eligibility of Claude structured outputs for ZDR is qualified, and restrictions apply to Covered Models. The applicable endpoint is `/v1/messages`.